**The migration made the bill go up: check the prompt**

A team moves its app from an older Claude model to a current one, leaves the prompt untouched, and sees spending rise or the model ranking come out oddly. The unchanged prompt is a plausible cause. Dated instructions carry more weight after the move, because a newer Claude model takes them more literally than its predecessor did. Judging a swap under those conditions can mis-rank the models and can increase cost. The leftover prompt material behind this effect is called legacy scaffolding.